A pharmacy chain's dashboard offers checkboxes for stores and for departments, and every ticked box narrows the Claude cost report. It worked until a manager ticked 18 stores and 4 departments and got an error.

The dashboard uses project tag filters in the Usage and Cost Analytics API, in beta under the header `analytics-usage-cost-2026-08-24`. A request can filter by up to 20 tag values in total, and one with more returns a `400` error. The manager's selection added up to 22.

Values for the same key combine with OR, and different keys combine with AND:

```
tags[claude_project][store][]=North
tags[claude_project][store][]=South
tags[claude_project][dept][]=Retail
```

This selects usage tagged `Retail` whose store is `North` or `South`. The developer caps the ticked boxes at 20 across all keys. These keys and values are in the URL, so they can appear in request logs.